**Where `CC-4410` sits in a cost row**

A value like `CC-4410` is nested under `tags`, then `claude_apps`, then the tag key, as in `{ "tags": { "claude_apps": { "cost_code": "CC-4410" } } }`. That is the `group` of a row when an eligible Claude Enterprise organization groups a beta Usage and Cost Analytics API report by `tags.claude_apps[cost_code]`. Python SDK code walks the same path:

```python
for row in rows:
    tags = row.group.tags or {}
    cost_code = tags.get("claude_apps", {}).get("cost_code")
```

The matching cost, expressed in cents, comes from `row.cost.amount`.